**Briefing: Model entitlements for Claude Enterprise (beta)**

Anthropic's Claude changelog carried an entry dated July 1, 2026, under the headline "Enterprise admins can now control model access for their team." It introduced model entitlements, a beta feature for admins on Claude Enterprise plans. The entry was tagged for the department "IT and admins" and the account type "Enterprise."

*What the feature governs.* Model entitlements are the controls that an admin uses to decide two things on behalf of users. One is the set of models that those users have access to. The other is the set of effort levels that they can use, where an effort level is a setting such as Medium or High.

*How widely a setting applies.* Admins have a choice of scope. They can set model and effort access for specific roles, or they can set it for the whole organization.

*Where it is configured.* The controls are on the model settings page, which is part of Admin settings. An Enterprise admin who wants to change which models or effort levels a team can use goes to that page.

*Status.* Anthropic labeled the announcement Beta and stated that model entitlements are in beta as of the July 1, 2026 entry.